**Q: The applicability brief Claude drafted is decent, but it doesn't read like ours, and I can't tell which conclusions are shaky. Any fixes?**

There is one fix for each problem in Claude Cowork. For style, drop a past applicability brief that you like into the working folder, the folder that holds the regulation, product descriptions and policies. Claude matches that brief's structure and voice.

For the shaky conclusions, add this line to your prompt:

```
flag any provision where you're not sure it applies to us
```

The flags tell you which applicability calls to check first when you review the draft.